**Self-hosted environments in Claude Managed Agents**

Claude Managed Agents are agents that Anthropic runs, with server-side sessions, sandboxed tools and an event stream. The `managed-agents/self-hosted-sandboxes` directory of Anthropic's claude-quickstarts GitHub repository shows how to run those sessions on infrastructure the developer controls. It holds four demos driven by a poller (`docker`, `docker-memory`, `archil` and `openshell`) and five variants started by a webhook (`cloudflare-containers`, `cloudflare-worker`, `daytona`, `modal` and `vercel`).

The central idea is the self-hosted environment. In the poller demos it is declared in `environments/self-hosted.yaml` with this setting:

```yaml
config: {type: self_hosted}
```

An environment of this type is a work queue rather than a sandbox template. A process on the host polls the queue using a credential called the environment key, and every session it claims runs in a short-lived sandbox of its own.

The `docker/` demo is the baseline and is built entirely on the `ant` CLI. Its host runs `ant beta:worker poll`, and each Docker container runs `ant beta:worker run`. The environment key is the single credential, and it is used everywhere, including inside the containers. An agent can read its container's environment, so in this variant the containers protect the host and do not protect sessions from each other.

The webhook variants reach the queue by another route. Anthropic sends the `session.status_run_started` webhook to a handler that the developer deploys. That handler verifies the webhook, drains the environment's work queue, and starts one sandbox for each session it claims. Each of the five variants does this on a different provider's compute.